Dana, the sole IT person at a small charity, wants to change outgoing-call settings for the whole organisation and wonders which ID to put in the URL. For account-level outbound calling in the Zoom Phone API, the path prefix carries no ID at all, unlike the site, user and common area levels. The Zoom plugin in Anthropic's knowledge-work-plugins repository lists six account-level operations:

```
GET    /phone/outbound_calling/countries_regions                   GetAccountOutboundCallingCountriesAndRegions
PATCH  /phone/outbound_calling/countries_regions                   UpdateAccountOutboundCallingCountriesOrRegions
GET    /phone/outbound_calling/exception_rules                     listAccountOutboundCallingExceptionRule
POST   /phone/outbound_calling/exception_rules                     AddAccountOutboundCallingExceptionRule
DELETE /phone/outbound_calling/exception_rules/{exceptionRuleId}   deleteAccountOutboundCallingExceptionRule
PATCH  /phone/outbound_calling/exception_rules/{exceptionRuleId}   UpdateAccountOutboundCallingExceptionRule
```

The only ID Dana ever supplies in these paths is `exceptionRuleId`, placed at the end when she updates or deletes a particular exception rule. Every path follows the base URL `https://api.zoom.us/v2`.